Oracle NetSuite is a supported connector in the Claude for Manufacturing plugin, and it offers both read and write access. To connect it, the user enables the Oracle NetSuite connector in Claude's connector settings. The plugin's `known-systems.md` reference notes that the sign-in picks the user's account, which means there is no account ID to enter during this setup.